Existing Python code that calls the Claude API through Anthropic's SDK can be affected in two ways by one particular package update: breaking changes may require rewriting parts of it, and a new minimum Python version may rule out the interpreter it runs on. The repository's `MIGRATION.md` guide documents both effects. The update in question is the major-version upgrade of the Anthropic Python SDK from 0.x to 1.x.